**Finding a Managed Agents session's token totals**

Token totals for a whole session, accumulated over every turn, are available in the Claude Managed Agents beta Sessions API through seven optional fields. `input_tokens` counts input consumed and `output_tokens` counts output generated. Tokens read from prompt cache are totaled in `cache_read_input_tokens`, while tokens spent creating prompt cache entries appear in `cache_creation`, split by cache TTL. The remaining three are `active_seconds`, `list_cost` and `server_tool_use`. A session's timing statistics are kept in `BetaManagedAgentsSessionStats`, and the object carrying the seven usage fields is `BetaManagedAgentsSessionUsage`.